# Review: a draft response plan for an exposed Agent Proxy pod

A teammate suspects that the Kubernetes Secrets of a self-hosted Agent Proxy, the proxy that carries Claude Code sessions' requests from the team's runners, were exposed. This is the draft plan:

```text
1. Run the suspected-compromise steps for each environment secret,
   then start new runners right away.
2. Shut down the old proxy pod.
3. Rotate the bundle credentials.
4. Start a new pod from last night's backup, with a new key.
```

**Line 1.** Following the suspected-compromise steps for every environment secret is the right opening move. Starting runners here isn't. Hold them until the very end, and start them with the old certificate authorities (CAs) removed.

**Line 2.** Two actions are missing. Revoke the Agent Proxy key before the shutdown, and remove the access of the old proxy's cloud identity along with it. The order is environment secrets, key revocation, and then shutdown and cloud access.

**Line 3.** Bundles are only part of what the old proxy could read. Add the credentials of every connector that was added without a bundle, and the sign-ins that sessions sent through the proxy. The test for inclusion is whether the old proxy could read the credential.

**Line 4.** Please drop the backup. Neither the old proxy's files nor its backups may be reused. A new key is also not enough: the new pod needs new CAs, plus a new cloud identity if it uses one. Reapply the settings and the request hook from copies kept off the old machine.